**When a customer workflow kicks off at Pendo, does the request pass through Pendo's own servers for the AI reasoning, and what does the agent get to work with?**

According to Zain Lakhani, Pendo's Chief AI Officer, the intelligence no longer runs through Pendo's own infrastructure. Every time Pendo starts a customer workflow, it spins up a Claude Managed Agents session on the cloud. As he put it, "We don't route through our own infrastructure for the intelligence anymore. We go directly to Claude." Pendo hands the session a copy of the customer's question, the intelligence insights, and what was learned from past sessions, and pairs all of that with Pendo data. The session then returns results.